**Calling Get Environment with curl on the Claude API**

Get Environment, the beta Claude API endpoint that retrieves one environment by ID, can be called directly at `api.anthropic.com` with curl:

```bash
curl https://api.anthropic.com/v1/environments/$ENVIRONMENT_ID \
    -H 'anthropic-version: 2026-10-21' \
    -H 'anthropic-beta: managed-agents-2026-04-01' \
    -H "Authorization: Bearer $ANTHROPIC_API_KEY"
```

The shell variable `ENVIRONMENT_ID` supplies the environment's ID in the path. The API key, held in `ANTHROPIC_API_KEY`, is sent as a bearer token in the `Authorization` header. Two further headers give the version and the beta.